**A long-standing link fails its recheck**

Months after a fitness-coaching app connected its AWS account to Anthropic, the platform team cleaned up old permissions. When an admin later rechecked the connection, an access error came back, and he worried that the link was gone.

The link is still there. When refreshing a linked account in Claude Platform's Verification Portal says “Couldn’t verify access”, the account stays linked in the meantime. This applies to AWS accounts, Google Cloud projects and Azure subscriptions. There are three possible explanations:

* The access was removed, which could have happened in the team's cleanup.
* The access was set up in a way that the portal no longer accepts.
* The access was never set up.

The remedy is to grant access again. The admin starts on the **Linked accounts** page, clicks **Link account**, enters the same account and runs the setup shown.